Since the application running a desktop session chooses the location and method for storing that session's data, Anthropic does not capture or store it. That arrangement makes Claude's computer use tool eligible for zero data retention, or ZDR, with restrictions for Covered Models. One part still passes through Anthropic: each API call carries screenshot images and action requests, which Anthropic processes in real time, and their retention falls under the API and data retention policy.